**Q: Say a client posts an Observation that's missing both its status and its code. I'd like to report both problems in a single response, and I believe FHIR allows that. Does it?**

Yes. The resource examples reference in the `fhir-developer` skill of Anthropic's Claude for Healthcare plugin shows one OperationOutcome, the resource used for error responses, carrying multiple problems. Each problem is a separate entry in the `issue` array and names the offending element in an `expression` array. Its example matches your scenario, with code `required` on both entries:

```json
{
  "resourceType": "OperationOutcome",
  "issue": [
    {"severity": "error", "code": "required", "diagnostics": "Observation.status is required", "expression": ["Observation.status"]},
    {"severity": "error", "code": "required", "diagnostics": "Observation.code is required", "expression": ["Observation.code"]}
  ]
}
```